A nurse who designs funny T-shirts on weekends has them printed to order and sells them on Etsy. The designs come easily to her, but each listing also needs a title, a set of tags and a description, and she keeps putting that writing off.

Print on Demand Listings for Etsy handles this part. It is a plugin, an add-on for Claude, listed in the Claude marketplace on claude.com. It writes Etsy titles, 13 tags and descriptions for print on demand products, so all three pieces of listing text come from one place. To get it, she opens the plugin's page at https://claude.com/marketplace/plugins/print-on-demand-listings-for-etsy and selects "Add to Claude". The plugin works with a seller's Printify shop.